**Empty folder, no SDK import yet: how do I wake the Claude API skill?**

*I thought it only triggers on an `anthropic` import. My new project has zero files.*

An SDK import is only one trigger. The `claude-api` skill bundled with Claude Code activates automatically in a project that already imports an Anthropic SDK, and it also activates when you ask Claude to help build something with the Claude API. A request such as "help me build a streaming chat app with the Claude API" works in an empty folder. If you prefer to be explicit, call the skill directly with its slash command:

```text
/claude-api
```

No installation is involved, since the skill ships with Claude Code.